**Q: We want to get ahead of the Claude Desktop older-servers change, but which servers do we test? Our allowlist has `*.example.com` in it, so it isn't a tidy list of names.**

Check two groups: the servers that your plugins' command-line tools connect to, and the servers on your list of allowed hosts. For a wildcard entry such as `*` or `*.example.com`, check the servers that your users actually have Claude connect to. Run the checks from your users' network. This applies to Claude for Government and Claude Desktop on third-party (3P), where commands that Claude runs in chats and tasks will stop connecting to HTTPS and SSH servers that support only older encryption methods. The date to be ready is January 4, 2027.